**Worked example: a Zoom Scribe upload that hangs and then times out**

A developer runs a hosted web page, fronted by nginx, that sends an uploaded MP4 to Zoom AI Services Scribe in fast mode, the synchronous transcription mode. The browser waits and then receives `504 Gateway time-out`. The reasoning below applies the Scribe troubleshooting guide in the partner-built Zoom plugin (anthropics/knowledge-work-plugins).

She first rules out a request-shape mismatch, because its symptoms are similar: a long-pending browser request and a backend that eventually returns a timeout or an empty upstream reply. The guide notes that the docs show JSON with a `file` URL, whereas the official quickstart also proxies multipart upload and forwards a `FormData` request.

With the shape confirmed, she turns to the 504. Its likely meaning is that the request reached the backend but synchronous processing ran too long for the edge/proxy path. Public HTTPS can time out even when the path is valid and the backend is healthy. In the guide's hosted samples, a ~17.2 MB MP4 took ~26s and a ~38.6 MB MP4 took ~26-37s. A ~59.2 MB MP4 completed on the backend in ~32-34s, yet some browser requests still timed out first.

To see whether the origin finished, she adds request-level logging of file name, file size, mime type, upstream elapsed time, and response payload size and top-level keys. The nginx access log shows `499`, and the app log later shows:

```
zoom_request_finished status: 200
```

That pairing means the transcription succeeded and only the browser-side request path was lost. She wraps fast mode in an async request/polling flow, as advised for hosted UIs, keeps fast mode for smaller interactive files, and moves large uploads and longer media to batch mode.